**Before and after: one Java batch method moved to the beta client**

Claude's Message Batches API processes Messages API requests asynchronously at 50% of standard prices. The Claude Java SDK method below submits a one-request batch on the standard path.

```java
import com.anthropic.models.messages.batches.BatchCreateParams;

MessageBatch batch = client.messages().batches().create(BatchCreateParams.builder()
    .addRequest(BatchCreateParams.Request.builder()
        .customId("request-1")
        .params(BatchCreateParams.Request.Params.builder()
            .model("claude-opus-5-6")
            .maxTokens(16000L)
            .addUserMessage("Describe the water cycle")
            .build())
        .build())
    .build());
```

Here is the same submission once the batch needs a beta feature. The variable `betaName` holds the name of a beta that the chosen model supports.

```java
import com.anthropic.models.beta.messages.batches.BatchCreateParams;

BetaMessageBatch batch = client.beta().messages().batches().create(BatchCreateParams.builder()
    .addBeta(betaName)
    .addRequest(BatchCreateParams.Request.builder()
        .customId("request-1")
        .params(BatchCreateParams.Request.Params.builder()
            .model("claude-opus-5-6")
            .maxTokens(16000L)
            .addUserMessage("Describe the water cycle")
            .build())
        .build())
    .build());
```

Four things differ between the listings.

1. The import gained a `beta` segment. `com.anthropic.models.beta.messages.batches` supplies `BatchCreateParams`, and also `BatchResultsParams`, for the beta path. Both are spelled exactly as their standard counterparts, without a `Beta` prefix.
2. The variable's type became `BetaMessageBatch`. Result classes are renamed on the beta path, so code that reads individual results swaps `MessageBatchIndividualResponse` for `BetaMessageBatchIndividualResponse` as well.
3. The call chain now starts with `client.beta().messages().batches()`.
4. A call to `.addBeta(...)` appeared on the outermost builder, the one that collects requests with `.addRequest(...)`. The inner `BatchCreateParams.Request.Params` builder carries the model, token limit and messages of a single request, and a beta name does not go there.